**Design note: Claude single sign-on through PingFederate**

**Goal.** Use PingFederate, one of the two supported Ping Identity products, as the identity provider for single sign-on (SSO) to Claude.

**Preconditions.** The Claude side must be a Team plan, an Enterprise plan, or a Console organization that has a parent organization. Domain verification in Claude's Identity and access settings has to be complete. The work calls for PingFederate Admin access, together with the Owner or Primary Owner role on a Team or Enterprise plan or the Admin role in a Console organization.

**Connection design.** The build has three parts:

1. A new SP (service provider) Connection, created from the SP metadata in the WorkOS setup flow. That flow is the SSO setup flow within Claude's Identity and access settings.
2. An Attribute Contract that includes `email`.
3. An Adapter Mapping in which the email attribute maps to the person's primary email field.

**Provisioning.** SCIM is an additional piece that only Enterprise plans and eligible Console organizations can use. It takes the form of an outbound provisioning channel whose target is the SCIM endpoint given in the WorkOS setup flow.

**Known limit.** These steps describe a general approach and not an exact click path, because PingFederate configurations vary significantly from one version or deployment to another. Guidance specific to PingFederate comes from Claude's Support team. If problems come up during the build, the request to Support should include details of the Ping environment.